Game engines with large binary assets, unconventional version control, and contributions from non-engineers all fall outside the conventional environment (Git, standard directories, engineers as the main contributors) that Anthropic's large-codebase guidance of May 14, 2026 assumes. Anthropic calls these non-traditional setups and says that teams working in them need to do extra configuration work to use Claude Code.